**Q: Caption length limits in canva-creator, by platform?**

The canva-creator skill, part of Anthropic's small-business plugin in the anthropics/knowledge-work-plugins repository, tells Claude to keep each social caption at a channel-appropriate length. It gives three figures:

- Instagram: up to 2,200 characters.
- Facebook: up to 500 characters, marked as recommended.
- X: up to 280 characters.

These apply in Stage 4, the copy drafting stage, where every social row on the posting calendar receives a caption. The skill also drafts LinkedIn captions, but its length guidance lists no number for that channel.